**Messages API plus MCP tunnel: which beta header?**

*I've seen three different dates on these headers. Send all of them?*

One is enough. Calling a private Model Context Protocol (MCP) server through an MCP tunnel, a research preview on Claude Platform, from the Messages API requires any one of `mcp-client-2026-11-21`, `mcp-client-2026-09-15` or `mcp-client-2025-11-20`. In the Python SDK, the value goes in `betas`:

```python
client = anthropic.Anthropic()

response = client.beta.messages.create(
    model="claude-opus-5-6",
    max_tokens=1000,
    messages=[{"role": "user", "content": "Use the hello tool to greet tunnel."}],
    mcp_servers=[
        {
            "type": "url",
            "url": "https://echo.YOUR_TUNNEL_DOMAIN_HERE/mcp",
            "name": "echo",
        }
    ],
    tools=[{"type": "mcp_toolset", "mcp_server_name": "echo"}],
    betas=["mcp-client-2025-11-20"],
)
```

Over HTTP, the value belongs in the `anthropic-beta` header. Don't confuse these with `mcp-tunnels-2026-06-22`, the separate beta for the Tunnels API.